**Q: Who's the target reader for "A complete guide to building skills for Claude"?**

Anthropic names four audiences for the guide, which it published on January 29, 2026, on the subject of skills, a way to teach Claude workflows once and have them applied consistently. First are developers who want Claude to follow specific workflows consistently. Second come MCP connector builders who are adding workflow knowledge to their integrations. Power users automating repeatable tasks make up the third group. The fourth is teams looking to standardize how Claude works across their organization. The intended readership therefore includes individual users and whole teams as well as people who build integrations.